**Our Managed Agents session on Amazon Bedrock mounts S3. I changed the budget and the update succeeded, so the sandbox is definitely up again, right?**

A successful response doesn't guarantee that. Changing `budget` through the beta Update Session endpoint (`POST /anthropic/v1/sessions/{session_id}`) restarts work that the budget stopped. In a session with an `s3_mount` or `s3_object` resource, that restart also starts the sandbox when none is running. However, the update succeeds even if the sandbox fails to start. To find out what went wrong in such a session, look at its `session.error` events. They report a mount or copy that failed, or a `working_directory` that cannot be created, and they can report other causes as well, so don't assume those are the only possibilities.